**Choosing MCP credentials before a session starts**

A Claude Managed Agents session gets its MCP credential references once, at creation. An update can later override the session-local `agent.mcp_servers`, so a developer might expect to change the credential references in the same call. That request would be rejected, because the API refuses any session update that sets them. The references needed for the work therefore belong in the create request, in the create-only field `vault_ids`.